Verifying an incoming Zoom webhook involves a signature check against the raw request body and the rejection of stale timestamps. The signature arrives in the `x-zm-signature` header, and the timestamp in `x-zm-request-timestamp`. Both checks belong to step 2, "Confirm Signature Verification", of the Webhooks 5-Minute Preflight Runbook, which the Zoom plugin carries in the `partner-built` folder of Anthropic's knowledge-work-plugins repository.